The root-cause-capa skill, in Anthropic's Claude for Manufacturing plugin, tells Claude to leave two parts of the 8D report empty on purpose: D6 (Implement and verify) and D8 (Close and recognize). Both appear as structured placeholders with their fields laid out. They are never pre-filled and never given plausible text that a reviewer might skim past and accept, because they depend on things that have not yet happened: proof that the action worked and a person signing their name.